**Q: The Masjidbox plugin shows as "Verified" in the Claude marketplace. I take it that means Anthropic built it?**

A: No, the plugin is made by Masjidbox. Verified is its developer tier, and the marketplace explains the label this way: "Verified plugins come from developers whose identity Anthropic has verified." The tier tells you that Anthropic has confirmed who the developer is, which is a different thing from authorship. The Masjidbox plugin, which finds a masjid (mosque) and reads information such as its prayer times, is listed in two marketplace categories, Faith and Reference docs.